**Q: Claude in Slack told me "Couldn't verify your organization's settings right now. Please try again in a moment." I figure someone disabled scheduled tasks. Should I chase down an admin to turn them back on?**

There's no need to yet. Claude Tag gives that reply when it can't check the scheduled tasks setting (also called Routines) at that moment. It means the check couldn't complete, not that scheduled tasks are off. Wait a moment and mention Claude again. When the **Scheduled tasks** switch really is off, the reply is a different one, beginning "Claude Tag is unavailable because Routines aren't enabled for your organization."